"Forum-Derived Top Questions (Phone)" is a reference file inside the phone skill of the Zoom plugin, a partner-built Claude plugin in the anthropics/knowledge-work-plugins GitHub repository. The file is a checklist of the most common recent Developer Forum questions about Zoom Phone integrations. It opens with routing questions to ask first, then covers Smart Embed failures, the `call_logs` migration, recording download errors, "not enabled" errors, webhooks, call correlation and pagination. Its path is `partner-built/zoom-plugin/skills/phone/references/forum-top-questions.md`.